The `estate-and-tax-brief` skill in Anthropic's Claude for Financial Advisors plugin sets a rule for effective tax rates in its prior-year tax look-back. Claude must report every effective rate together with the tax dollars and the income amount behind it, and "never a bare percentage." The stated purpose is that the advisor can reproduce the arithmetic from the figures shown in the brief.